Read-only status covers any Claude Tag Bundle credential that has a setting the Claude Tag API lacks. Examples of such settings are a limit on HTTP methods, another port, and extra JSON Web Token (JWT) claims. One of them is enough: the API, which is in beta for Claude Enterprise organizations only, can read the credential, but an update or delete returns `400` with `credential_read_only`.